Four game developers share one Claude Code configuration, but each keeps the project in a different directory, and one path contains a space. They want an automatic script to be found on every machine without hard-coding anyone's home folder.

Scripts called by Claude Code hooks should be given absolute paths, and the placeholder `${CLAUDE_PROJECT_DIR}` supplies the project root. Quoting depends on how the hook's command is written. In exec form, the path needs no quoting:

```json
{
  "type": "command",
  "command": "${CLAUDE_PROJECT_DIR}/.claude/hooks/run-tests-async.sh",
  "args": []
}
```

In shell form, where a shell interprets the command string, the path should be wrapped in double quotes, which JSON requires them to escape:

```json
{
  "type": "command",
  "command": "\"${CLAUDE_PROJECT_DIR}/.claude/hooks/run-tests-async.sh\""
}
```

Either entry can go in the shared `.claude/settings.json`, and each developer's copy then points at the script in their own project directory.